Counts of delegations and remote compute jobs appear in per-user analytics for Claude Enterprise organizations as `delegation_count` and `remote_compute_job_count`. With `skills_used_count`, `distinct_session_count` and `message_count`, they make up `science_metrics`. Design project counts are `distinct_projects_created_count` and `distinct_projects_used_count`, which sit with their own `distinct_session_count` and `message_count` in `design_metrics`. Both objects arrive in rows from `GET /v1/organizations/analytics/users`, the Claude API's List User Activity endpoint, which requires an API key with the `read:analytics` scope.